Repair requests from the public reach an appliance-warranty company as free-form uploads. One agent reads them and a second agent books technician visits, both inside the same multiagent session. The developer discovers that a file saved by the first agent is visible to the second and wants a firmer wall.

In Claude Managed Agents (beta), agents in one multiagent session share the sandbox, its files, and the vault credentials. Only their tools and conversations are separate.

The stronger design uses two sessions, each with its own environment and its own vault. The reading session handles the uploads, and the acting session holds the booking credential. The application sits in the middle and passes only fixed fields across, such as an order ID, instead of the customer's text or the reading agent's prose.